**Adding a workspace that a telemetry destination already lists**

Suppose a script adds the same workspace to the same Claude API telemetry destination twice. The second request changes nothing, and what comes back is the existing entry from the destination's workspace list. Code therefore does not have to check whether a workspace is already listed in order to avoid a duplicate. This is how Add a Telemetry Destination Workspace, the POST endpoint that adds one workspace to a destination's list, treats a workspace that is already present.